**Q: I do marketing, and a colleague told me the brand voice part of the Agility CMS plugin for Claude only handles text for web pages. I mostly write emails and social posts, so it's no use to me, right?**

Your colleague has the scope too narrow. The skill is called `brand-voice`, and emails and social posts are both among the kinds of copy it covers. The full range is website copy, articles, headlines, calls to action, meta descriptions, emails and social posts.

It works in two ways: it can write copy, or it can review copy. In both cases the aim is for the text to match an organization's brand voice and guidelines. It is one of six skills included in the Agility CMS plugin on the Claude marketplace.